**Running many sandboxes for many customers**

Twenty agent sandboxes for twenty Linked billing customers means twenty separate deliveries, each sandbox getting only the OAuth access token of the customer it serves. Under the Claude Platform OAuth beta, the back end must never make that match from something the sandbox submits, such as a customer name in a token request. It relies on the identity that the sandbox itself has, for instance its pod identity.